Nothing has to be switched on to make `claude-mythos-5-1` think, since its thinking mode is always active. The amount of thinking is the model's own decision, shaped by an effort setting that starts at `high` on the Claude API when a request leaves it out. Anthropic's term for this arrangement is adaptive thinking, listed for the verification-only Claude Mythos 5.1 as "Adaptive (always on)".